A customer's team reading about Claude's tool use in their own bucket sees the calls that were made and what came back. On Claude Platform they don't see how the business serving them defined its tools or its MCP servers, since those definitions are left out. A customer who holds the bucket and sends requests might infer the tool definitions anyway, so the business should keep secrets out of them. These rules govern Transcripts, the readable copies of prompts and responses in Enterprise Frontier Safeguards (EFS).